**Retrospective: a rate table that had to be rebuilt**

During a Claude API cost review, a platform team could not load Anthropic's Pricing page. The team held a credential for the Usage and Cost Analytics API, so it used the fallback: dividing the amounts from `GET /v1/organizations/analytics/cost`, which are in cents, by the matching token counts from `GET /v1/organizations/analytics/usage` over one shared range. The quotient is an effective realized rate, meaning what the organization was actually charged per token. The first table had three defects.

*The range was cut carelessly.* The analyst set `ending_at` to the moment the script ran. Both ends of the range belong on UTC midnights. Each endpoint also returns a `data_refreshed_at` value, and `ending_at` has to fall at or before whichever of the two is earlier. The rerun compared the two values, took the earlier one, and ended on the last UTC midnight that did not pass it.

*Some rows showed a rate of zero.* All of them had the service tier `priority`. Token cost reads zero on those rows, so dividing them produces no usable price. The rerun dropped them from both reads.

*One model's rate was accepted unchecked.* That model had long context pricing, under which its prices change with prompt length. A derived rate for such a model must be checked against the Pricing page before it is used. Because the page was still unreachable, the team held that row back and released it only after the comparison could be made.

The final report stated that the Pricing fetch had failed and that the rates came from the analytics reports.